**The notice for an `availableModels` block**

An `availableModels` allowlist in Claude Code settings can block the model set for a subagent, in which case a replacement model is used. For a top-level subagent in an interactive session, a notice reports the swap by naming both the requested model and its replacement. If you need a particular model to run, edit the blocked value so that it is one the allowlist permits.